**Q: Why is server-side clearing of tool results off by default in anthropics/commerce-agents, and what threshold should I pick?**

The config field `clear_tool_results_above_tokens`, which has the API clear the oldest tool results once a request passes a given number of input tokens, defaults to 0, meaning off. The repository's deployment guide gives the reason: the feature, server-side context editing, is in beta on every platform. For the threshold, the guide says to use the API's own default trigger, 100,000 tokens. Its reasoning concerns the cache. Every clearing causes the messages that follow the cleared results to be re-read instead of being taken from cache. The field applies to long sessions on the 5.5 models in the Messages API runtimes.